**URL length cap in URL-mode elicitation**

URL mode is the kind of MCP elicitation in which Claude Code asks whether to open a server's link in the browser. Claude Code passes the URL as a command-line argument to the system's URL handler and caps that argument's length. If the URL is over the cap once escaped, the user can only decline. Each character that needs escaping, such as `%` or `&`, counts four times: itself plus three escape characters. A URL with none reaches the cap at about 8,000 characters, and one where every third character is `%` reaches it at roughly 4,000.